"We only have three jobs running, so how is the queue full?" asks a developer at a recipe site that uses the Claude Message Batches API to add dietary tags. Their tracker counts each submission as one item, although every submission holds tens of thousands of recipes.

The processing queue limit counts batch requests, not Message Batches. A batch request is one part of a Message Batch, here a single recipe to tag. One Message Batch can contain thousands of batch requests, and each of them counts toward the limit on how many can be queued at the same time.

Timing matters as well. A batch request stays in the processing queue until the model has successfully processed it, so submitting it doesn't free its place. The tracker should total the unprocessed recipes across all open batches before sending another.